Following an old internal runbook, a developer at a map-tile company generates a key in the Claude Console and pastes it into the process that runs an agent's sandbox on the company's own machines. The process points at the AWS-hosted Claude endpoint, and the key doesn't work.

That process is a worker on a self-hosted Claude Managed Agents environment, and the pasted credential is an environment key. Environment keys generated in the Claude Console don't work with the Claude Platform on AWS endpoint, so generating a fresh one changes nothing.

On Claude Platform on AWS, the worker authenticates in one of two ways: with AWS IAM through SigV4 (requests signed with AWS credentials), or with an API key generated in the AWS Console. The console matters here. The runbook's step should change from an environment key in the Claude Console to one of these AWS credentials.